**Estimating input tokens for a 200-line build log**

One or two tokens per line is the figure to add when budgeting a tool output that is delivered late on the Claude Messages API. A build log of 200 lines therefore gains 200 to 400 tokens beyond its own content. The increase comes from text that the API inserts when async tools are in use, meaning a call was first answered with a `tool_result` whose `status` is `"running"`. Running results get short added text too, and all of it counts toward input tokens.